**Keeping `PATH` when adding an environment variable**

Passing a single variable to a TypeScript Agent SDK `query()` call drops everything else, `PATH` included, because the supplied object becomes the subprocess's environment with no merge against `process.env`. The fix is to copy the parent environment and add to it. The same object can carry `CLAUDE_AGENT_SDK_CLIENT_APP`, which names your application in the User-Agent header. Values may still be overridden by the `env` block of a settings file. All of this concerns the option called `env`.

```typescript
options: {
  env: { ...process.env, CLAUDE_AGENT_SDK_CLIENT_APP: 'my-app' },
}
```